When can a wedding planning app safely throw away months of old chat? Its Claude assistant uses async tools for slow venue availability checks, plus threshold compaction (`compact_20260112`) on the Messages API, which produces `compaction` blocks.

The messages before a block can go only when two things hold: the block has a summary, and no async call was running at it. A call was running if its latest result before the block has `status: "running"`. A block whose `content` is `null` has no summary. The API ignores it and nothing is compacted, so the original messages stay.

Messages kept for a running venue check aren't permanent. Once a later block has a summary and no call was running at it, everything before that later block can be dropped. Doing so also undoes any `tool_addition` or `tool_removal` block among those messages.